Halfway through a chat, a cooking-class assistant switches from browsing lessons to guiding a live session. The app rewrites its system prompt at that moment, and the cached prompt stops matching, since prompt caching in the Claude API is a prefix match and any changed byte invalidates what follows.

A mid-conversation system message fits this case. On models that support it, the operator (the developer running the app) leaves top-level `system` alone and appends a `{"role": "system", ...}` entry to `messages`. The cached prefix survives, and the instruction carries operator authority. Mode switches and injected state are the intended uses.

```python
messages = history + [
    {"role": "user", "content": user_message},
    {"role": "system", "content": "Live class mode: give one step at a time."},
]
```

The entry must follow a user message (or an `assistant` message ending in server-tool use) and be last or followed by an `assistant` turn. Unsupported models return a 400.